**A bookkeeping agent that won't finish pausing**

An accounting startup runs an invoice-matching agent on its own server with self-hosted Claude Managed Agents. The on-call engineer paused the agent after seeing odd outbound requests. More than a minute later, the session still shows `pausing`.

Waiting longer is the wrong move. The sandbox is where the session's tools run, and compromised code in it can freeze its worker and go on running with the sandbox's network access.

Two conditions call for stopping a sandbox by hand: you suspect that it's compromised, or its session remains `pausing` after a minute. The engineer has both. She needs an administrator's credential and a terminal prepared the same way as for pausing an agent. With those, she stops the sandbox, force-stops the session's work item (its entry in the environment's queue), and revokes and replaces the credentials that the sandbox could read.